**The `date` parameter of List User Activity**

`date` is an optional query parameter of the Claude API's List User Activity endpoint, which serves Claude Enterprise organizations using a `read:analytics` API key. It names the single day to report, written as a UTC date in YYYY-MM-DD format. The value can be no earlier than 2026-01-01. A request uses either `date` or `starting_date` (the parameter that opens a date range), not both.

```http
GET /v1/organizations/analytics/users?date=2026-02-10
```